The place of use settles which product you set up for a private Model Context Protocol (MCP) server. Use in claude.ai by your organization's members leads to Claude Enterprise. Use in a Messages API app or a Claude Managed Agents agent leads to Claude Platform. In the product you land on, you get access to MCP tunnels and set one up so Claude can reach the server. Keep in mind that the Claude Platform side is in research preview, and that using the server in both products takes a tunnel for each.